# Diagnosing a Silent Command Channel in the Zoom Video SDK for Web: A Decision Guide

The command channel in the Zoom Video SDK for Web carries custom messages between participants in the same session. The partner-built Zoom plugin for Claude, kept in Anthropic's `knowledge-work-plugins` repository on GitHub, includes a Web command channel guide that ties three common failures to their causes. Match the symptom to one of the cases below.

**Does `command-channel-status` never fire?** This event reports whether the channel is connected. When it stays silent, the cause the guide gives is that `getCommandClient()` was not called. Joining a session does not take care of this step, so the application must call `client.getCommandClient()` explicitly after the join to activate the channel.

**Are commands failing to arrive on Web?** The guide names two causes: `getCommandClient()` was not called after join, or the event listeners were registered before join. Correct ordering fixes both. Join the session first, call `getCommandClient()` second, and register listeners third:

```javascript
await client.join(topic, jwt, userName);
const cmdClient = client.getCommandClient();
client.on('command-channel-status', (status) => { /* ... */ });
client.on('command-channel-message', (payload) => { /* ... */ });
```

**Are messages lost between different SDK platforms?** A Web client may exchange commands with a Linux or Windows native client. When such cross-SDK messages do not arrive, the guide attributes the failure to a version mismatch or to timing issues between the SDK platforms. Its recommended remedy is of a different kind from the first two: add a server-side polling fallback, in which the client repeatedly asks a server for status.